**Capability profile of an unmodified `cma-sandboxes` pod**

Anthropic's `cma-sandboxes` Helm chart runs self-hosted sandboxes for Claude Managed Agents (beta), one Kubernetes pod per session. With the published image and default egress, a pod is restricted in what it can install and fairly open in what it can reach.

**Software.** The image is Alpine Linux, and it comes with `bash`, `curl`, `jq`, and the `ant` CLI. The chart runs it as a non-root user on a read-only root filesystem. An agent therefore can't install packages during a session.

**Destinations that are open.** The public IPv4 internet.

**Destinations that are closed.** The network policies block three groups: private address ranges, the cloud metadata server, and the addresses that you enter in `egress.clusterCIDRs`.

**Outside the policies altogether.** Ports that the cluster's own nodes listen on aren't covered. This holds for every cluster and both egress modes, so isolating the nodes falls to whoever operates the cluster.

**What this means under prompt injection.** Prompt injection is text in an agent's input that redirects the agent. An injected agent can send what it reads to any address that the sandbox can reach, which by default means any public IPv4 address you haven't blocked.

**How the profile shifts with `fqdnGke`.** This second egress mode, available on GKE with Dataplane V2, inverts the logic. Connections are limited to port 443 on hosts that you list, and no ranges are blocked. Whatever address a listed name resolves to is allowed, so only hosts with trusted DNS belong on the list. Data can still leave inside DNS lookups.